**Pre-archive checklist for a workspace linked to an EFS user profile**

Archiving is the irreversible step in deleting the user profile of an Enterprise Frontier Safeguards (EFS) customer on Claude Platform. It is also unavoidable when the profile has a linked workspace, since the API rejects the delete request until all of them are archived. Confirm each item before you archive.

- [ ] **No request carries the user profile ID.** Stop them yourself first. Archiving stops requests too, though not always at once.
- [ ] **Open Safety Cases are closed.** Have the customer respond, then wait for closure. Anthropic might not read a response that arrives after the bucket is detached.
- [ ] **You know whether a bucket is attached.** Moving traffic to the workspace without EFS does not release a customer-held bucket. The bucket and any key are still on the linked workspace, and archiving is the action that detaches the bucket.
- [ ] **Needed files and message batch results are downloaded.** Archiving blocks later downloads.
- [ ] **Anything you must erase is deleted.** Archiving leaves files and batch results in existence while removing your ability to delete them.
- [ ] **Every linked workspace is on your list.** One unarchived workspace is enough for the delete to be refused.

With all boxes ticked, archive each linked workspace using the steps for an attached user profile. If a bucket was attached, allow 3 hours before you send the delete request, because the API refuses it until that time has passed.